**Q: My Claude Code hook uses `${CLAUDE_PROJECT_DIR}` to find the files Claude is editing. After Claude enters a worktree, the variable should point at the worktree, right?**

No. `${CLAUDE_PROJECT_DIR}` doesn't follow Claude into a worktree (a separate working directory with its own branch). It keeps pointing at the directory where the session started, so a hook command like this one still runs the script from that original location:

```bash
${CLAUDE_PROJECT_DIR}/.claude/hooks/check-style.sh
```

To get the worktree path, read the `cwd` field in the hook's input JSON. After Claude enters a worktree, `cwd` holds the worktree root. Keep in mind that it tracks Claude's location, so the value moves again when Claude runs `cd`.